**My cost model assumes one turn equals one request. Still valid with resumption?**

*I've run Claude API workloads for a long time and have always budgeted that way.*

That assumption no longer holds once you enable Resumable Messages (beta, header `resumption-2026-10-08`). A single turn can span several requests: the first one, plus resuming requests that send a resumption token to continue the unfinished turn. The feature has its own pricing, which determines how the requests of a turn are billed, so base your estimate on Resumable Messages pricing.

Count retries as well. If a resuming request fails with a 429 error, a 5xx error or a stream `error` event, you send it again with the same token. The API bills each retry that it serves, each served retry generates new output, and server tools can run again.